`web_fetch_20250910` is a server tool type that can share a `tools` list with tools you define yourself in a Claude API request. Its entry here is short: `type`, `name` and a `max_uses` of 5. A user-defined client tool beside it supplies `name`, `description` and `input_schema`. With both listed, Claude can call the two in one turn. This Python SDK list is passed to `client.messages.create` as `tools=tools`:

```python
tools = [
    {"type": "web_fetch_20250910", "name": "web_fetch", "max_uses": 5},
    {
        "name": "run_command",
        "description": "Run a shell command on this computer and return its output.",
        "input_schema": {
            "type": "object",
            "properties": {
                "command": {"type": "string", "description": "The command to run"}
            },
            "required": ["command"],
        },
    },
]
```